# Decision guide: thinking parameters and SDK calls for Claude Sonnet 5.5

This guide covers extended thinking, in which Claude reasons in `thinking` blocks before its final answer, on `claude-sonnet-5-5` with the Anthropic Python SDK. In each snippet, `client = anthropic.Anthropic()` and `messages` is a list of messages.

**Do I have to pass `thinking` to get it?** No. Claude Sonnet 5.5 uses adaptive thinking, where the model picks the amount of thinking per request, whether you write `thinking={"type": "adaptive"}` or omit the parameter. Pass it when you want `"display": "summarized"`, since thinking text is otherwise empty.

**Can I set a thinking token budget?** Not on Claude Sonnet 5.5. The older form `{"type": "enabled", "budget_tokens": N}` is not accepted by this model. Use adaptive thinking and choose an effort level, the setting for how hard the model thinks, in `output_config`.

**Which method fits the job?**

| Need | Method |
|---|---|
| One complete response | `client.messages.create` |
| Content as it arrives | `client.messages.stream` |
| The input size of a message list | `client.messages.count_tokens` |

Switching from `create` to `stream` leaves the thinking settings unchanged, and the call becomes a `with` block:

```python
with client.messages.stream(
    model="claude-sonnet-5-5",
    max_tokens=16000,
    thinking={"type": "adaptive", "display": "summarized"},
    output_config={"effort": "xhigh"},
    messages=messages,
) as stream:
    for event in stream:
        print(event.type)
```

Counting needs the model ID and the messages, and the number is in the result's `input_tokens` attribute:

```python
result = client.messages.count_tokens(model="claude-sonnet-5-5", messages=messages)
print(result.input_tokens)
```